**Questions and answers: Parcha's research product for compliance analysts**

Parcha, which provides AI-based customer due diligence to banks and fintechs, built an open-source intelligence research product on the Claude Agent SDK. These answers draw on Anthropic's customer case study.

**What work does the product address?**
Parcha observed that compliance analysts at every institution spend hours using Google for open-source research on businesses and individuals. The case study gives three faults of that work: it is time-consuming, it is unauditable, and it is difficult to standardize.

**Why was Parcha's enterprise solution a slow way to reach these analysts?**
Bringing it to an institution meant a lengthy sales cycle, deep integrations and a custom implementation.

**Where did the idea come from?**
Parcha's team had begun using the Agent SDK for its own engineering workflows. That experience showed the team that the agentic framework could also drive customer-facing compliance workflows delivered directly to analysts.

**How much credit does Parcha give the Agent SDK?**
CTO Miguel Rios Berrios said Parcha "literally would not have built this product without it." He compared the product's reach to that of coding agents: "It allows us to reach every compliance person with a solution out of the box, in the same way that coding agents put power into every engineer's hands."

**What does Parcha say about the standards its tools meet?**
According to Rios Berrios, Parcha's bank-grade compliant tools are built and certified using Claude models, and they pass some of the most challenging model governance evaluations in the industry.